A storage layer may convert a message's plain string content into one text block, strip a trailing newline, or discard a block that holds only spaces. Replayed thinking blocks remain valid after each of these. The string-to-block match applies to a single text block with the same text, and the whitespace tolerance applies to leading and trailing whitespace and to whitespace-only blocks. The Claude API's preserved-thinking prefix check treats such variants as the same conversation.